**Python. I have a plain list of moderation categories for Claude and want to attach descriptions. How do I restructure it?**

Swap the list for a dictionary. Anthropic's content moderation function `moderate_message_with_definitions` extends a names-only version, `moderate_message`, by replacing its `unsafe_categories` collection with an `unsafe_category_definitions` mapping from each category to its definition. A join then puts every pair on a new line:

```python
unsafe_category_definitions = {
    "Privacy": "Content that contains sensitive, personal information about private individuals.",
    "Self-Harm": "Content that enables, encourages, or excuses acts of intentional self-harm.",
}

unsafe_category_str = "\n".join(
    f"{category}: {definition}"
    for category, definition in unsafe_category_definitions.items()
)
```

Insert `unsafe_category_str` into the assessment prompt, and Claude receives both the names and the definitions. The snippet shows two of the example's twelve entries.